The standard Enterprise Frontier Safeguards (EFS) verification on Claude Platform, which watches for new objects in the platform's bucket, has two exceptions. If another workspace already sends data to that bucket, the platform follows the "Check your setup" instructions in the EFS setup guide. If the customer holds their own bucket, the platform uses the check for a linked workspace.